`xdg-open` is the Linux command for launching a Claude Code deep link from the shell, and most desktop environments provide it. It hands the `claude-cli://` URL to the handler that Claude Code registered:

```bash
xdg-open "claude-cli://open?repo=acme/payments&q=review%20open%20PRs"
```

A successful call opens a new terminal window running Claude Code with the prompt pre-filled. If the shell reports that the command isn't found, install the `xdg-utils` package, which minimal server images, containers and WSL distributions often leave out.